SEP-2484, a Model Context Protocol (MCP) Process proposal created on 2026-03-27, places its conformance test requirement on the `Final` status and not on `Accepted`. A gate at `Accepted` would demand tests before Core Maintainers had agreed that a feature belongs in the specification, so effort would be wasted on SEPs that end up rejected. At `Final`, the hard requirement sits beside the existing reference implementation requirement: the SEP already has consensus, and the work that remains is implementation. The gate covers Standards Track SEPs that change observable protocol behavior.